**Autonomous development on large enterprise codebases**

Taking in millions of lines of code, mapping each dependency, and then coordinating thousands of specialized agents that plan, build and validate production-ready code is the workflow one company describes in the Powered by Claude directory on claude.com. Claude is credited with the core of it: whole codebases are mapped relationally, and code is written, refined and tested before it goes back to engineers. The company is Blitzy, which claims to be the first autonomous software development platform made for large, complex enterprise codebases.